**Fields covered by regex and BM25 tool search**

`tool_search_tool_regex_20251119` and `tool_search_tool_bm25_20251119` differ in query format but cover the same four parts of a tool definition:

1. The tool name
2. The tool description
3. The argument names
4. The argument descriptions

These are the regex and BM25 variants of the Claude API's tool search tool, which Claude 4.5 and later models use to discover tools on demand. Switching from one variant to the other does not change this list.